Deep reasoning, workflow automation and flexible agentic tasks were the purposes Anthropic cited for enterprise-grade agents running on its models within Microsoft's tools. From September 24, 2025, users could build such agents, orchestrate them and manage them by picking Claude Sonnet 4 or Claude Opus 4.1 from the model options in Microsoft Copilot Studio.